Sofia's language-exchange app on the Zoom Video SDK for Web sends several kinds of custom messages, and she needs a tidy way to tell them apart, including ones that are malformed or unrecognized.

The Zoom plugin's Web command channel example, in Anthropic's knowledge-work-plugins repository, shows a pattern. The sender wraps each command in JSON with a type:

```javascript
const message = JSON.stringify({ type, data });
cmdClient.send(message);
```

The receiver parses `payload.text` inside a try/catch and logs the raw text if that fails:

```javascript
client.on('command-channel-message', (payload) => {
    try {
        const data = JSON.parse(payload.text);
        handleCommand(data);
    } catch (e) {
        console.log('Raw command received:', payload.text);
    }
});
```

A switch on `data.type` then routes the command:

```javascript
function handleCommand(data) {
    switch (data.type) {
        case 'ping':
            console.log('Received ping');
            break;
        default:
            console.log('Unknown command type:', data.type);
    }
}
```

Sofia adds one case per message kind, and the default case handles unknown types.